**Worked example: a text editor session, command by command**

An application has given Claude the Claude API's text editor tool (`text_editor_20250728`) and asks for a small change to a Python project. The application executes each request. The field `tool_use.input.command` holds one of four values: `view`, `create`, `str_replace` or `insert`. Below are four illustrative inputs and the handler's duty for each.

**1. Looking around.**

```json
{"command": "view", "path": "src"}
```

`view` returns a directory listing for a folder and the contents for a file. Besides `path`, it accepts an optional `view_range`.

**2. Changing one string.**

```json
{"command": "str_replace", "path": "src/app.py",
 "old_str": "retries = 1", "new_str": "retries = 3"}
```

The handler counts matches for `old_str`. A single match is replaced with `new_str`. No match, or several matches, is an error.

**3. Adding a line at the top.**

```json
{"command": "insert", "path": "src/app.py",
 "insert_line": 0, "insert_text": "import logging\n"}
```

The text goes after the line numbered `insert_line`. A value of 0 stands for the beginning of the file, so the import becomes the first thing in it.

**4. Writing a whole file.**

```json
{"command": "create", "path": "README.md", "file_text": "# App\n"}
```

`create` writes `file_text` to `path`, either making a new file or overwriting an old one. If `README.md` is already there, the handler backs it up.

Before any of the four steps touches the disk, the handler resolves `path` to canonical form and confirms that it lies inside the fixed project root, since the value is untrusted model output.